Claude Mythos 5.2 (`claude-mythos-5-2`) has the same token specifications as Claude Fable 5.2 (`claude-fable-5-2`). Each model's context window holds 1M tokens, a figure that is both the default and the maximum. Output from either model is capped at 128k tokens. For tokenization, meaning how text is divided into the tokens that these limits count, both rely on the tokenizer that Anthropic introduced with Claude Opus 4.7.